**Your project rules in a non-interactive Claude Code review**

Running a Claude Code bug review non-interactively with `-p` doesn't cause it to drop your written instructions. The review that `/code-review` performs on your branch's changes keeps to the same file of rules in a `-p` run as it does when you type the command at the prompt of a session. The file it follows in both modes is your `CLAUDE.md`.